The exit ticket, in Anthropic's `k12-lesson-plan-creation` skill (repository anthropics/k12-teacher-skills), is the closing task in which students answer a social studies lesson's supporting question with evidence. Its form depends on grade band. For K–2 it is a drawing plus 1–2 dictated or written sentences, or else a class discussion in which the teacher records responses. For grades 3–5 it is one paragraph using the claim-evidence-reasoning structure.